**Q: Every MCP call in our Claude Code logs is named "mcp_tool". I figured that's a bug, since a few Claude Desktop events do show real names.**

It's the expected output when `OTEL_LOG_TOOL_DETAILS` isn't set. Claude Code's `tool_result` and `tool_decision` OpenTelemetry events then omit argument content and redact `tool_name` to the literal `"mcp_tool"` for user-configured MCP servers. Some context survives: `tool_result` keeps `mcp_server_scope`, and `tool_decision` keeps `tool_source`.

The Desktop events are an exception. For Claude Desktop's in-process servers, in sessions that Claude Desktop owns, both events also keep the `mcp_server_name`/`mcp_tool_name` pair inside `tool_parameters`. Set `OTEL_LOG_TOOL_DETAILS=1` to get call detail for the user-configured servers.